`disableBundledSkills`, or a `ship-local` entry under `skillOverrides`, in a Claude Code settings file can make `/ship` unavailable. `/ship` is the command that opens a pull request or merge request. Remove the setting and the entry from each of your own settings files. To learn which settings loaded, run `/status` at the Claude Code prompt, outside the Desktop app, and read its `Setting sources` line. Changing managed settings means asking your administrator.